A knitting-pattern organizer has its own downloader. Whenever Claude needs a pattern page, the app's Python code requests the link, strips the HTML and sends the text back in a second call. The developer is tired of maintaining it.

The web fetch tool on the Claude API replaces that loop. It is a server tool, meaning Anthropic's API retrieves the content during the request and inserts it into the conversation. The app executes nothing for it and returns no `tool_result`. In the Python SDK, one entry enables it:

```python
tools=[{"type": "web_fetch_20260318", "name": "web_fetch"}]
```

Timing changes in one case. If Claude calls web fetch together with a client tool (one that the app runs itself) in the same group of parallel tool calls, the fetch is held until the app sends back the client `tool_result` blocks.